Writing from a brief while sticking to a voice guide is something a Claude Cowork user doesn't need to structure from scratch. Skills built for it, /draft-content among them, come bundled in the Marketing plugin. Some users can't add the plugin yet because their admin manages plugins. They can still ask Claude directly for a blog post, landing page copy, emails and ad copy in the brand voice, and that prompt runs fine with no plugin installed.